**Q: One of my MCP tools takes several minutes per call. Will my Claude Code session be stuck the whole time?**

Not from version 2.1.212 onward. That release of Claude Code made MCP tool calls running longer than 2 minutes move to the background automatically, so that the session stays usable. You don't have to trigger the move yourself. If 2 minutes is the wrong point for your tool, the environment variable `CLAUDE_CODE_MCP_AUTO_BACKGROUND_MS` configures the threshold. The same variable can also disable the behavior, in case you would rather not have long MCP calls backgrounded automatically.